A logistics company runs an internal dispatch assistant on Claude and has moved every workspace off its old Amazon S3 bucket. Its developer assumed the connection to that bucket would lapse, but the status has read **Draining** for weeks.

That bucket is customer-owned storage for Enterprise Frontier Safeguards (EFS), which is in beta. **Draining** means that a workspace once used the bucket and none does now, and the status doesn't clear by itself. Anthropic's use of a draining bucket ends when the organization deletes its storage destination, Anthropic's record of the bucket, which the Admin API calls External Storage.

The developer should first confirm that the team is finished with the bucket, because the delete can't be undone. Eligibility matters too: Claude Platform on AWS doesn't allow the delete once a workspace has used the destination, and Claude Platform allows it only for organizations recorded as using Claude for internal tools alone.